**Google Cloud (Anthropic managed): creating a memory store**

Google Cloud (Anthropic managed) exposes the Claude API's beta Create a Memory Store endpoint under `claude.googleapis.com`. The URL contains the project, the `global` location and the workspace ID, followed by `/invoke/v1/memory_stores`. The curl request sends `anthropic-version`, `anthropic-beta` and a bearer token printed by `gcloud`, and it creates a named container for agent memories.

```bash
curl https://claude.googleapis.com/v1/projects/$ANTHROPIC_GOOGLE_CLOUD_PROJECT/locations/global/workspaces/$ANTHROPIC_GOOGLE_CLOUD_WORKSPACE_ID/invoke/v1/memory_stores \
    -H 'Content-Type: application/json' \
    -H 'anthropic-version: 2026-10-21' \
    -H 'anthropic-beta: agent-memory-2026-07-22' \
    -H "Authorization: Bearer $(gcloud auth application-default print-access-token)" \
    -d '{"name": "x"}'
```